Community feedback in the Model Context Protocol (MCP) project pointed to two problems with its collaborative groups: the delegation of authority was unclear, and groups followed inconsistent processes. The response combined shared governance rules with a standardized charter template, both written for MCP's two group types, Working Groups (WGs) and Interest Groups (IGs). These were established in SEP-2149, "MCP Group Governance and Charter Template", a Specification Enhancement Proposal dated 2025-01-15. It is now Final and stands as a historical record of the accepted design.